**Threat model: the uploader as adversary**

*Scope: an AI security server that returns verdicts on file frames for Inference hooks, a Claude Enterprise feature. File checks are in beta, and frames arrive only with **Check files** on.*

**Disguised file.** The caller chooses `file_name` and can influence `media_type` and `size_bytes`, and none of the three need match the file. Anthropic can also clean or shorten the name. Mitigation: never allow a file because it is called `notes.txt` or claims to be small.

**Hostile bytes.** When `content.type` is `base64`, `content.data` is the whole file as the upload route received it, in padded base64 (RFC 4648 section 4). Nobody has checked it. It can be malformed or built to harm a parser. Mitigation: treat any parser that opens it as exposed to the uploader.

**Edited label.** With `sensitivity_labels.type` set to `found`, `labels` lists 0 to 16 Microsoft Purview sensitivity labels in no set order. A label is only text in the file, so anyone who can edit the file can change or remove one. An empty list says only that Anthropic found no label. Mitigation: examine every entry, and give the empty list a deliberate verdict.

**Swap under a familiar name.** When an upload replaces a stored file, `file_name` is the stored file's name while the other `file` fields describe the incoming file. Nothing in the frame distinguishes a replacement from a new upload, so a server that remembers approved names could wave through different bytes. Mitigation: base each verdict only on what the frame holds, which also gives the same file the same answer each time.

**Exposure through logs.** `actor`, `file_name`, and `content` can hold personal data. Mitigation: keep all three out of general-purpose logs.